**Q: My MCP server named `workspace` started getting skipped with a warning in Claude Code. I suspect the name itself is the problem. Is it?**

It is. Claude Code 2.1.128 made `workspace` a reserved MCP server name, and existing servers that use it are skipped with a warning. Give your server a different name to avoid the conflict.

The same release offers a convenient way to check the result. As of 2.1.128, the `/mcp` command shows the tool count for each connected server, and it flags any server that connected with 0 tools. After renaming, open `/mcp` to see whether the server is connected and how many tools it exposes.